**We use a custom model name that Claude Code doesn't recognize, but it has "sonnet" in it. I figured that keyword was enough to get the full system prompt. Right?**

No. Claude Code 2.1.330 (November 20, 2026) changed unrecognized model names containing "sonnet" or "haiku" to use the shorter system prompt, the same treatment that other unrecognized names get. Having one of those words in the name doesn't set your model apart.

If you want the full system prompt, set this environment variable:

```
CLAUDE_CODE_SIMPLE_SYSTEM_PROMPT=0
```

Its scope is broad: with the value `0`, Claude Code gives every model the full system prompt, not only the custom name you had in mind.